**Q: I've heard the Jobber plugin for Claude just makes changes to your account on its own, with no chance to check them first. True?**

No, the plugin's listing in the Claude marketplace says the opposite. It states: "Review and approve changes before they're made." So according to the listing, you see a proposed change and approve it before it takes effect in Jobber. The same listing describes the plugin's scope as getting answers and taking action across six areas of a Jobber account: clients, quotes, jobs, invoices, payments, and schedule. Taking action is part of what the Jobber plugin offers, and the listing pairs that with your review and approval.